**Can the model string from our direct Claude API config be reused as is on Claude Platform on AWS, or do we need a second set of IDs?**

Reuse it. Claude Platform on AWS takes the bare first-party model ID, such as `claude-opus-5-6`, so one config value serves both. Never add `anthropic.` to the front. That prefix belongs to Amazon Bedrock, a separate service that AWS operates. In Python, with `AWS_REGION` and `ANTHROPIC_AWS_WORKSPACE_ID` set in the environment, a call looks like this:

```python
from anthropic import AnthropicAWS

client = AnthropicAWS()
client.messages.create(
    model="claude-opus-5-6",
    max_tokens=1024,
    messages=[{"role": "user", "content": "Name three sorting algorithms."}],
)
```